**What Linked billing allows you to charge**

Linked billing, a beta Claude Platform OAuth feature, lets your app charge Claude API usage to a customer's Claude organization, but only usage that the customer directs you to make. That means the Claude usage that the customer and their users cause in your product. Your own usage, such as testing, evaluations, or work for other customers, must not be billed to them. The Claude API can't verify this, so the responsibility is yours. You accept the Linked Billing Beta Terms when you create your app.